**Verifying that prompt caching hits**

To confirm that a Claude API prefix is being reused, compare the usage figures of consecutive calls. In the Claude Cookbook's auto caching demo of August 9, 2026, call 1 wrote 13,097 tokens and read 0, then call 2 read back all 13,097. The uncached run read 0 both times, and a prefix that changes on each call shows the same zeros. The number that separates these cases is the cache-read token count, labeled `cache_r` in the demo's output table.